During a busy afternoon, Lucía's Claude Code session keeps reporting that the API is overloaded. The first retries follow each other so quickly that they all hit the same congestion, and she has taken to waiting a minute and resubmitting by hand.

When the API rejects a request with a `529` overloaded error, Claude Code retries after a waiting period called backoff. `CLAUDE_CODE_OVERLOADED_RETRY_BASE_DELAY_MS` sets the starting delay of that backoff, 500 milliseconds by default. Raising it spreads the retries over a longer window when the API is at capacity. The variable requires Claude Code v2.1.292 or later.

```bash
export CLAUDE_CODE_OVERLOADED_RETRY_BASE_DELAY_MS="4000"
claude
```

Only whole milliseconds from 500 to 32000 in plain digits are accepted. Claude Code treats any other value, such as `4s`, `4,000`, or `60000`, as unset.